A backend developer named Tomás wants the coding sessions on his company's own machines to query the internal inventory API and call an in-house deployment tool. He does not want to hand those sessions the passwords and keys for either service. The self-hosted Agent Proxy for Claude Code, in beta as of December 18, 2026, addresses this case. It lets Claude Code sessions on an organization's self-hosted runners use its internal APIs and tools without being given the credentials of the organization's services. The proxy sits between the sessions and the services, checks each request with Anthropic's servers, and adds the credentials itself to requests that are allowed. Tomás should know two limits: some session data still reaches Anthropic, and sessions can reach other hosts directly unless network rules restrict the runners to the proxy.